The Batch API halves what Claude Haiku 4.5 charges, with a 50% discount on input and on output alike. Batching does not unlock the longest outputs for this model, however. The `output-300k-2026-03-24` beta header allows up to 300k output tokens on the Message Batches API for a named set of models, and Claude Haiku 4.5 is absent from that set. Its successor, Claude Haiku 5.5, is included.